Code that logs `message._request_id` loses its ID after switching from `client.messages.create()` to `client.messages.stream()`. In the Anthropic TypeScript SDK, messages assembled from a stream do not carry that property. The ID of the Claude API request is found on the stream object instead, and it is read either after awaiting `finalMessage()` or from within a `text` event handler. The name to use is `stream.request_id`.

```typescript
const stream = client.messages.stream({
  max_tokens: 1024,
  messages: [{ role: "user", content: "Write a haiku" }],
  model: "claude-opus-5-6"
});

const message = await stream.finalMessage(); // has no _request_id
console.log(stream.request_id, message.content);
```